**`ANTHROPIC_FOUNDRY_API_KEY`**

`ANTHROPIC_FOUNDRY_API_KEY` is the environment variable that supplies the default API key for `AnthropicFoundry`, the Foundry client of the Anthropic Python SDK. The client's `api_key` argument defaults to this variable. A developer can therefore pass the key explicitly to the constructor, as below, or set the variable and let the argument fall back to it.

```python
from anthropic import AnthropicFoundry

client = AnthropicFoundry(
    api_key="...",  # defaults to ANTHROPIC_FOUNDRY_API_KEY environment variable
    resource="my-resource",
)
```